A travel-booking company's account was set up long ago on terms under which Anthropic retains none of its request data. Now the team wants its itinerary-planning agent to run on Claude Fable 5.2 (`claude-fable-5-2`) and assumes changing the model ID is all it takes.

The retention terms stand in the way. That older arrangement is legacy zero data retention, or Legacy ZDR. Claude Fable 5.2 carries a model-specific requirement of 30-day data retention, so it is not offered under Legacy ZDR. The one exception is express authorization from Anthropic.

Before scheduling the migration, the team has to settle which path applies. Either the agent runs with 30-day data retention, or the company obtains Anthropic's express authorization to use Claude Fable 5.2 under Legacy ZDR. Without that authorization, the model isn't available on those terms.